Before uploading a new skill version to the Claude API, a developer gathers all of the skill's files under one top-level directory and checks that SKILL.md sits at that directory's root. Files spread across several top-level directories do not meet the requirement, and neither does an upload without a root SKILL.md. These conditions govern the `files[]` form-data parameter of the beta Create Skill Version endpoint, `POST /v1/skills/{skill_id}/versions`.